**`ModelLine` (Claude Models API)**

`ModelLine` is the type in the Claude Models API that names a Claude model line, such as `opus` or `sonnet`. It takes one of five string values: `"haiku"`, `"sonnet"`, `"opus"`, `"fable"` or `"mythos"`. The set is not closed, because more lines may be added as new values.

```
ModelLine
  "haiku"
  "sonnet"
  "opus"
  "fable"
  "mythos"
```